**Q: Is a plain `mkdir data` good enough when rebuilding the directory for a Claude Enterprise MCP tunnel on Docker Compose? We have no current backup. And can I bring the stack up right after?**

Use this command instead, from the install's deployment directory, so the directory gets the right permissions:

```bash
sudo install -d -m 0700 -o 65532 -g 65532 data
```

It creates `data/` with mode `0700` and sets both the owner and the group to `65532`.

Hold off on starting anything. The second step is to store your connect token again while leaving the stack stopped. The certificates go back next, and creating both containers again comes only after setup passes or the certificate copy is done. If the connect token you stored is a new one, have an Owner revoke the old token at the end.